**`provider: "custom"` for a search backend inside your network**

`provider: "custom"` on the built-in `websearch` server, pointed at a search index running inside your boundary, keeps the search backend of Claude Desktop on third-party (3P) within your network. A self-hosted MCP server aimed at such an index does the same. Queries go to whichever backend you configure. This choice does not hide them from your inference provider: in every web search option the model emits the search call, so the query is part of the conversation.